Rockhopper MCP handles approvals from within an AI assistant. A user can request, approve or cancel a review on a specific version of a file without leaving the workflow in progress. The Claude marketplace listing for Rockhopper names four tools concerned with reviews: `create_review_request`, `approve_review`, `cancel_review` and `get_reviews`. Managing approvals is one of the four uses that the listing describes.